A retired schoolteacher keeps a modest investment account with etoro and has started using Claude to think through everyday questions. She would like to bring the two together, asking about markets in plain conversation, but she wants to be sure that whatever links them comes from etoro itself.

The etoro connector on the Claude marketplace answers this. It is etoro's official connector, and its purpose is to connect an etoro account to Claude so that the user can explore markets through conversation. She can recognize the listing by its name, etoro, and by its tagline: "Where Our Collective Intelligence Meets Your Claude." The listing carries an "Add to Claude" button, which opens in a new tab. Once her etoro account is connected, she can put her market questions to Claude as ordinary messages.